LEARNINGS.md, the deployment notes in Anthropic's archived riv2025-long-horizon-coding-agent-demo repository, includes a full audit of all five GitHub Actions workflow files for hardcoded values. Findings are given a severity, and the label "[must fix]" has a specific meaning: every item carrying it breaks the workflow for any new deployment. Among the audited files are `agent-builder.yml` and `stop-agent-on-close.yml`.